Ruby 3.2.0 is the lowest language version that a project can be on when it calls the Claude API through Anthropic's Ruby library. A project on Ruby 3.1, for example, falls below that line and would have to move to 3.2.0 or newer first. This minimum, written as Ruby 3.2.0+, belongs to the Anthropic SDK for Ruby, the `anthropic` gem.